Hoping to nudge Claude's habits, the builder of a coupon-verification service adds a custom description and a timeout under one of the browser abilities in her request. The Claude API rejects it.

She is editing `configs` on the browser use toolset, and that object is narrow by design. Its keys are member names, meaning the individual tools in the set, and each value accepts only `enabled` and `defer_loading`. Any other field is rejected, and so is an unknown member name. Descriptions are defined by Anthropic. The computer use toolset follows the same rules.

```json
{
  "type": "browser_toolset_20260801",
  "configs": { "javascript_exec": { "enabled": true } }
}
```

She has no need to list members she isn't changing. Leaving a member out, giving it `{}` and restating its default are equivalent, and each keeps that member at its defaults.